**Q: Are the Zero Trust controls Anthropic recommends for agents buildable today, and will the tiers stay fixed?**

According to Anthropic's guide "Zero Trust for AI Agents", every capability it describes exists today, but the tooling and adoption are still maturing. It also warns that its countermeasures depend on the supporting infrastructure and services that surround your agentic deployments. The tiers are not expected to stay where they are. The guide calls this a fast-moving space and says to expect the Advanced tier to become the Enterprise standard as the space evolves, and Enterprise to become Foundation. What is aspirational for most organizations now is therefore expected to become standard practice, and today's standard practice the minimum.